**Token saved, but Telegram messages don't reach the session**

After installing the Telegram plugin and saving his bot token, mobile developer Sean is still in the same Claude Code session he started an hour ago. Nothing he sends the bot shows up there.

The Telegram plugin is a Claude Code channel, an MCP server that pushes events into a running session (channels are in research preview). Messages to the bot reach a session started with the channel flag, so Sean exits Claude Code and restarts it:

```bash
claude --channels plugin:telegram@claude-plugins-official
```

Next, at the Claude Code prompt, he reconnects the plugin's MCP server so that it starts with his token:

```
/mcp reconnect plugin:telegram:telegram
```

The line `Reconnected to plugin:telegram:telegram` tells him the server has started. Pairing his Telegram account is the remaining step.